**With `fallbacks` set, who sends the second request after a decline: my code or Anthropic's servers?**

The Claude API does. The beta server-side `fallbacks` parameter names a model to try when the first one refuses. On a policy decline, for example from Claude Fable 5.2, the API re-runs the same request on the fallback model inside the same call. Your client makes one request and needs no resend logic.

The fallback model can refuse too, and `stop_reason: "refusal"` on the final response means the whole chain refused.

Server-side fallback isn't offered everywhere. The Batches API rejects `fallbacks`. Amazon Bedrock, Vertex AI and Microsoft Foundry don't have it, and it isn't listed for Claude Platform on AWS; there, register the client-side `BetaRefusalFallbackMiddleware` on your Python client.